**The `thinking-binding-controls-2026-08-01` beta header**

`thinking-binding-controls-2026-08-01` is the Claude API beta header to send when the API should drop mismatched thinking blocks itself after threshold compaction replaces history with a summary. It pairs with a thinking block binding setting: `prefix_mismatch_behavior` set to `"drop_block"`. The Java and PHP SDKs spell the setting `prefixMismatchBehavior`, and the C# and Go SDKs spell it `PrefixMismatchBehavior`. Claude Sonnet 5.5 and Claude Haiku 5.5 support this only with `thinking: {"type": "adaptive"}`. Under any other thinking setting on those two models, the application removes the blocks itself.